**Q: I want to script the housekeeping for our Anthropic organization: members, workspaces, spend reports. What kind of credential does a program need for that?**

You need an admin credential: either an Admin API key or an admin token. These are what a program holds to manage an organization on Claude Platform. What the program can do depends on which credential it has, but the work falls across a few APIs. The Admin API handles members, invites and workspaces. The Compliance API exposes activity records. The Usage and Cost Analytics API reports usage and cost, which covers your spend reports. Not every credential reaches every one of these, so list the APIs that your script will call first, then pick a key or token that can reach them.